Fable limit resets, which give back usage spent on Fable models as part of the Claude Fable 5.2 launch offers, come with several terms. If the subscriber cancels or downgrades the Claude plan before using a reset, that reset is no longer available. Resets have no cash value and can't be transferred. They may also be removed for fraud, abuse, or violation of Anthropic's terms.